A bike-share rider app has one handler for interrupted web lookups, and it only fires on `pause_turn`. When Claude reads a city's road-closure page and asks for dock availability from the app's own function at the same time, the handler stays silent and the rider gets no route.

That response is not a pause. Whenever a Claude API response leaves a client `tool_use` block waiting, meaning a call that the app's code must run, its `stop_reason` is `tool_use` and never `pause_turn`, even if a server tool call is also unfinished. Re-sending the content alone is the method for pauses. Here the app runs the dock function and sends the response back as an `assistant` message, followed by a new user message holding one `tool_result` block per `tool_use` block, with the same `tools` array.